**Q: How do I see which accounts are on track to blow through or fall short of this month's ad budget in Windsor.ai for Social Ads?**

Run the `/pacing` command. In the Windsor.ai for Social Ads plugin for Claude, `/pacing` shows month-to-date ad spend, meaning what has been spent so far in the current month, against budget. It does this for every connected account, client or brand. Along with those figures, it shows the ones that are projected to over-spend or under-spend, so the output covers both the spend to date and where it is projected to end up relative to budget.